**`tool_choice` `auto` for thinking before a call**

The `auto` value of `tool_choice` is the Claude API setting that lets the model think before it calls a tool. Pair it with a prompt that says when the tool should be called. Forcing the call with `any` or `tool` doesn't allow this: adaptive thinking then produces no thinking block, and deprecated extended thinking returns a 400 error. When the goal is a guaranteed shape for the tool input or for the answer, use strict tool use or structured outputs.